**Q: A dumb baseline that always picks the most common answer does surprisingly well on my eval. What's going on?**

The audit guide of the eval-audit-and-sweep skill, from Anthropic's anthropics/cwc-workshops repository, says that if a no-op or majority-class baseline scores well above chance, the eval is at least partly measuring an annotation artifact. Annotation artifacts are surface patterns that let a trivial baseline score well without solving the task, such as the question's length, its keywords or the ordering of multiple-choice options. The guide cites natural-language inference datasets, which famously leaked the label into the wording of one side of the pair, so a model that never saw the other side could score far above chance.